`get_1099_report_summary` is the first Xero read in year-end mode of the tax-season-organizer skill, which belongs to Anthropic's small-business plugin. For a US organisation, Xero already computes the 1099 view, so this one call returns the payees, their totals for the year and each contact's tax-ID status. The skill tells Claude to treat the result as the 1099 candidate list and skip to the W-9 check, which looks at whether a tax ID is on file.